Qonto's AI Lab is a 15-person team at the financial services company Qonto. In late 2025 it built AI agents into the Qonto app to take over the repetitive parts of financial admin: preparing payroll transfers, drafting invoices and answering questions about the numbers. Anthropic's case study on Qonto says the agents' most complex work runs on Claude, which Qonto accesses through Amazon Bedrock, and it names AWS as the partner.